**Why a triage report says "Model hypothesis"**

Issues marked **Model hypothesis** in a report from Anthropic's Sentry triage quickstart are ones without a root-cause analysis from Seer. The scheduled agent makes a single Seer attempt per run and, if Seer is unavailable, applies that label to the remainder rather than trying again. The quickstart stresses that this is not an auth failure. Possible causes are an organization that hasn't enabled Seer, a plan that excludes it, missing repository/code mappings, or an unsupported issue category. Even when Seer does answer, its output is evidence-backed advice and does not authorize Autofix or a pull request.